ZDR, short for zero data retention, is unavailable for Claude Managed Agents (beta), including its scheduled deployments, with one exception: self-hosted Managed Agents under Legacy ZDR. Managed Agents sessions are stateful resources. A session's transcript persists until the developer deletes it, whether a person or a cron schedule started the session.